A freelance video editor has wrapped up a long project and no longer needs Claude Duet working in Slack. He assumes that unlinking Slack will also make it forget the deadlines and names that came up in earlier conversations.

Only the first half works that way. With Claude Duet, you start every app connection yourself, and you can disconnect any app at any time. Access is managed in your Claude settings. Disconnecting an app stops Claude Duet from accessing it from that point on. Memory of past information from earlier conversations is kept, however, so details from those earlier conversations can remain after Slack is disconnected.

Claude Duet is a research preview of Claude that you message like a person. It is available by invitation on Pro, Max, and Ultra plans in the US, India, Indonesia, Brazil, and Japan.